**Q: I'm new to scArches. Am I right that the saved reference model has to come from scvi-tools? And how do I open it?**

You are right. The scArches (single-cell architecture surgery) reference in the scvi-tools skill of Anthropic's bio-research plugin states that the model must have been trained with scvi-tools. Loading it is the first step in mapping a query, your new dataset, to the reference. Use the `SCVI` class for a saved SCVI model, or the `SCANVI` class when you want label transfer.

```python
import scvi

reference_model = scvi.model.SCVI.load("reference_model/")

# Or load scANVI for label transfer
reference_model = scvi.model.SCANVI.load("reference_scanvi_model/")

print(f"Model type: {type(reference_model)}")
print(f"Training data shape: {reference_model.adata.shape}")
```

The two print statements show the model's type and the shape of the data it was trained on.